**What does `workspace_policy_violation` mean, and who can fix it? I'm a developer calling the Claude API, not an admin.**

Your request to Create Workspace (`POST /v1/organizations/workspaces`) breaks your organization's Workspace Policy. The API answers with HTTP status 400 and puts `workspace_policy_violation` in `error.details.error_code` of the response body. The error message says which rule the request broke, so start there.

From that point you have two routes. You can change the request so that it follows the rule named in the message, or you can take the message to an organization admin, who can see and change the Workspace Policy in the Console.